**Picking a model for a multi-cloud deployment**

A product that runs on several providers and summarizes long conversations without stopping them may want one model listed on all of them. Intersect the lists for the Claude API, Amazon Bedrock, Amazon Bedrock (bedrock-runtime), Claude Platform on AWS, Claude Models on Google Cloud (Google managed) and the Anthropic-hosted and Azure-hosted Microsoft Foundry options, and six models remain for background compaction, a beta needing `compact-2026-09-04`. They are Claude Haiku 5.5, Sonnet 5, Sonnet 5.5, Opus 4.8, Opus 5 and Opus 5.5.